Claude Managed Agents webhooks were extended on June 30, 2026 to three lifecycles: agents, deployments, and deployment runs. A webhook notifies a developer's system when an event happens, which removes the need to poll. Each lifecycle had its own group of supported event types. Examples of what a developer could react to were a newly published agent version, a paused deployment, and a failed scheduled run.